**Questions and answers: why the Cowork allowlist didn't fix a connector**

*I added my service's domain under Add a website, and my connector behaves exactly as before. Why?*
That list governs shell commands, which Claude runs in a virtual machine (VM) when a Cowork task runs on your computer. It doesn't cover connectors, desktop extensions or local Model Context Protocol (MCP) servers. The same holds for **Additional allowed domains**, the Team and Enterprise name for the list.

*What does the list do, then?*
It widens what shell commands can contact. With **Which sites to allow** (individual plans) or **Domain allowlist** (Team and Enterprise) set to **None**, the commands reach `anthropic.com` and `claude.com` hosts plus whatever domains the list contains.

*Which route does connector traffic take?*
Claude Desktop handles it outside the VM and usually passes it to Anthropic's servers, which contact the service. If your organization deploys Claude Desktop with its own model provider, the requests go straight from your computer to each connector's service.

*And desktop extensions or local MCP servers?*
Both run on your computer, outside the VM, and use the computer's network connection.

*Is there any exception?*
There can be one for MCP servers that a plugin adds, including the plugin's connectors. In setups where Claude starts them in the VM or contacts them from it, the network settings do apply.

*Where should I send my admin on a Team or Enterprise plan?*
For connectors and desktop extensions, the page is **Organization settings > Connectors**. For the hosts that shell commands can reach, it is **Organization settings > Capabilities**.